**Getting from "And 3 more?" to 5**

For Claude to reply "3 + 2 is 5" to the question "And 3 more?", it needs to see where the 2 came from. The request therefore includes the user's original "What's 1 + 1?" and Claude's own earlier answer, "1 + 1 is 2.", ahead of the new question. Past assistant responses belong in the history just as past user messages do. On Amazon Bedrock, this full record of previous exchanges is the message list your code sends with every request.